**Artifact tasks blocked when Claude Code has no fetched flags**

Asking Claude to read a public artifact from another organization fails in a Claude Code session that doesn't fetch feature flags from Anthropic. Publishing a design system as an artifact is blocked too, unless two conditions hold: the version is v2.1.334 or later, and the fetch was disabled by `CLAUDE_CODE_DISABLE_FEATURE_FLAGS`, `DO_NOT_TRACK`, or `DISABLE_TELEMETRY`. Even then, check the remaining requirements of the publishing command, `/design-sync`.